The `memory/glossary.md` template in the memory-management skill of Anthropic's productivity plugin (repository anthropics/knowledge-work-plugins) organizes workplace shorthand into four tables: Acronyms, Internal Terms, Nicknames → Full Names, and Project Codenames. The Acronyms table has three columns, for the term, its meaning and its context. Its opening, with one of the skill's sample rows, looks like this:

```markdown
## Acronyms
| Term | Meaning | Context |
|---|---|---|
| PSR | Pipeline Status Report | Weekly sales doc |
```